Either a `baseUrl` or a `resource` must be given when PHP code sets up Claude on Microsoft Foundry with the Anthropic PHP SDK. The API key is not one of the arguments below, since it is read from `ANTHROPIC_FOUNDRY_API_KEY`. Direct instantiation is ruled out by a private constructor, which leaves the static method `Foundry\Client::fromEnvironment`:

```php
use Anthropic\Foundry;

$client = Foundry\Client::fromEnvironment(
    baseUrl: 'https://<resource>.services.ai.azure.com/anthropic/v1',
);
```